**Reviewing a teammate's Security posture rules: one pages on silence, one counts rows. Approve?**

*The first fires when no attestation activity turns up after a change we expected. The second fires on a row count.*

Both need rework. A rule over Compliance API Activity Feed data should fire on an activity that your security information and event management (SIEM) system has stored, never on the absence of one. An activity you have not stored may simply be late, or it may be a change that the feed does not record, so silence proves nothing.

The counting rule needs a step in front of it: deduplicate the activities by `id` before counting them. Anthropic's sample burst rule counts with `count(distinct id)`.